Task 1 of the initiating-coverage skill, the company research task in Anthropic's anthropics/financial-services repository, counts a company's website and investor relations (IR) pages among its primary sources. From them it gathers four kinds of material: investor presentations, earnings transcripts covering the last 2-3 quarters, press releases and product documentation. The skill belongs to the repository's equity-research vertical plugin.